Nadia is building a study helper for a tutoring company. Students want to upload photos of worksheets, tutors want answers that point back to the textbook passage, and she sends the same long course material with every request. She wants one place to learn what Claude offers for these needs.

That place is the "Features of Claude" module, sixth in the Claude Academy course "Claude with Google Cloud's Vertex AI". It covers extended thinking, image support, citations and prompt caching.

The Image support lesson relates to her worksheet photos, and the Citations lesson to her textbook references. Prompt caching, the topic for her repeated material, gets three lessons: Prompt caching, Rules of prompt caching and Prompt caching in action. A quiz on features of Claude ends the module.